**Plant controller here. If the overall OEE figure lands above 100%, the fault has to sit in one of the three inputs, doesn't it? I'm asking how the Claude for Manufacturing report skill sees it.**

Yes, that is how the OEE reference of the daily-production-report skill reads it. The composite is only the product of three components:

```
OEE = Availability × Performance × Quality
```

Since the composite follows from them, the reference says that a composite outside 0–100% means one of the components is wrong. The place to look is therefore availability, performance or quality. The skill also requires all three to be shown separately in the report, never the composite alone, and it range-checks each component against 0–100% as a check of its own.